Developers looking for AI assistance while building applications with the SAP Mobile Development Kit (MDK) can find a plugin for that purpose among the Claude marketplace listings. According to its listing, the plugin covers AI-assisted development of MDK applications, which are described there as cross-platform mobile apps. Its name is SAP MDK MCP Server.